What has to be sent when a team puts a prebuilt worker on its own server to handle agent sessions? The answer is the same for the Claude API and for Claude Platform on AWS: the beta header `managed-agents-2026-04-01` is required. A beta header gives access to features that are not yet in the standard API, and self-hosted workers run through one that is still in beta on both platforms, the Managed Agents API.